**No fallback copy during a storage outage**

The operations lead for a warehouse inventory assistant is writing an outage runbook. His draft says: "If our bucket is unreachable, Anthropic parks the data on its side and we fetch it whenever we're ready."

That line is wrong for Enterprise Frontier Safeguards (EFS, in beta) with customer-owned storage. The data in question is Sealed Safety Data, meaning prompts, responses and model reasoning encrypted in Anthropic's format. If a write to the customer's bucket fails, Anthropic retries, but only for a limited time. It doesn't redirect the data to Anthropic-managed storage, and it deletes data that hasn't reached the bucket. This holds for both Amazon S3 and Google Cloud Storage buckets.

The runbook's first step should be to tell the Anthropic account team as soon as anyone notices a failure, alongside work to get the bucket accepting writes again.